# Decision Guide: Putting Content into a Zoom Video SDK for Linux Session

A bot built on the Zoom Video SDK for Linux has several ways to send something to other participants. The choices below come from the Zoom plugin's Linux guide. Two of them must be set on the session context before joining.

**Does the bot generate its own video frames?** Implement `IZoomVideoSDKVideoSource` and assign the object to `session_context.externalVideoSource` before the join. The class needs `onInitialize(IZoomVideoSDKVideoSender* sender, IVideoSDKVector<VideoSourceCapability>* caps, VideoSourceCapability& suggest)`, `onStartSend()`, `onStopSend()` and `onPropertyChange(...)`. With the sender stored as `video_sender_`, a frame is sent by `video_sender_->sendVideoFrame(y, u, v, w, h, 0, rotation)`.

**Does it supply its own audio?** Assign a virtual microphone ahead of joining, and connect audio unmuted. `MyAudioMic` here is a class implementing `IZoomVideoSDKVirtualAudioMic`.

```cpp
session_context.virtualAudioMic = new MyAudioMic();
session_context.audioOption.connect = true;
session_context.audioOption.mute = false;
```

**Does it need to control its video or list cameras?** Use `IZoomVideoSDKVideoHelper` from `getVideoHelper()`. It has `startVideo()`, `stopVideo()`, `rotateMyVideo(90)` and `getCameraList()`, the last returning `IVideoSDKVector<IZoomVideoSDKCameraDevice*>*`.

**Does it share content?** Use `IZoomVideoSDKShareHelper` from `getShareHelper()`. Call `startShare()`, or pass an external source to `startSharingExternalSource(shareSource)`. `stopShare()` ends the share, and `isSharingOut()` gives a bool result.

**Is the content text?** Use `IZoomVideoSDKChatHelper` and pick the method by audience, everyone or one user in private:

```cpp
IZoomVideoSDKChatHelper* chat = video_sdk_obj->getChatHelper();
chat->sendChatToAll("Hello!");
chat->sendChatToUser(user, "Private message");
```